The head of a client services group noticed that her people spent long stretches preparing reports and little time with customers. She suspected they also missed growth opportunities buried in the numbers.

PayPal reported changes on both counts from AMOS, its Account Management Operating System, an AI-powered analytics platform built on Claude. The PayPal case study on claude.com said that AMOS cut report prep time to 5–10 minutes. It also said that AMOS surfaced weekly merchant growth signals, some of which had previously gone undetected. The study tied these gains to how account managers spent their days: it said this freed them to spend more time with merchants. The manager treated these as PayPal's reported results when sharing them with her team.